A data engineer wonders whether processing one note and processing twenty will mean learning two different procedures. The architecture of clinical-note-extract, a skill in Anthropic's experimental Claude for Healthcare plugin, uses one path for any number of notes:

```
schema  →  extract-batch.js  →  records[]  →  validation pass  →  report
```

The schema lists the variables to extract. It goes to `workflows/extract-batch.js`, which runs one worker without tools for each note and enforces the schema on the output, producing the records. A validation pass follows, consisting of a span check on the quoted text plus a code lookup per code system. The report comes last. The skill's `SKILL.md` file is the orchestrator, and it moves through four steps: define, extract, validate and report.